**Handoff memo: verifying our exported Access Transparency events**

To the engineer taking over event verification:

We are a parent organization on Claude Platform, and we keep exports of Access Transparency events (`anthropic_access` and `cmek_preserve`) from the Activity Feed. Anthropic commits such events to an append-only, signed transparency log. The log is in beta, so its endpoints and response shapes can change.

**Credentials.** One key is enough. Our parent-organization key for the Compliance API reaches the logs of all our enrolled children, and a request picks the child by passing `organization_id`. Enrollment is the condition: the parent key reads a child's log only when that child is enrolled. Even then, the endpoints return `404` until the child's first Access Transparency event creates its log.

**Tooling.** We use `axt-verify`, the verifier that Anthropic publishes as open source at https://github.com/anthropics/axt-verify. It needs `ANTHROPIC_COMPLIANCE_ACCESS_KEY` to be set.

**Procedure.** Treat each child as a separate verification with its own state. Split any combined export by organization before running `axt-verify events FILE`, and verify each part with its own `--org`. An event whose `organization_uuid` differs from the UUID given to `--org` fails.

**Background reading.** If you want to check what the tool computes, these are the standards:

| Topic | Standard |
|---|---|
| Canonical JSON for leaves | RFC 8785 |
| Merkle tree, inclusion proofs, consistency proofs | RFC 9162 |
| Tile, entry bundle, and checkpoint formats | C2SP tlog-tiles and C2SP signed note |

The log is provided for information. It is not designed or certified to satisfy any security, privacy, or regulatory requirement.